Reacting to events in the Zoom Video SDK for Windows, such as a change in a user's video status, takes three steps. First, write a delegate class that overrides the callbacks, for instance `onUserVideoStatusChanged`. Second, register it on the root SDK object with `sdk->addListener(new MyDelegate())`. Third, let the events come in, which happens automatically after registration. The base class that `MyDelegate` derives from, which has 80+ callbacks, is `IZoomVideoSDKDelegate`.